# Decision Guide: Formatting a Cell Under the dcf-model Skill

Anthropic's financial-services repository includes a dcf-model skill that tells Claude how each cell in an Excel discounted cash flow (DCF) model should appear. Its number formats follow the standards of the xlsx skill, which it uses for spreadsheet operations. The questions below lead to the right treatment.

**Is the value a year?** Format it as a text string, so that it reads "2024" and not "2,024".

**Is it a percentage?** Apply `0.0%`, which shows one decimal place.

**Is it currency?** Amounts in millions take `$#,##0`, and per-share amounts take `$#,##0.00`. The header must always state the unit, as in "Revenue ($mm)".

**Is it some other large number?** Use `#,##0`, which adds a thousands separator.

**Could it be negative?** Negative numbers appear in parentheses through `(#,##0)`, never with a minus sign.

**Could it be zero?** Number formatting should display every zero as "-". The skill's example format covers positives, negatives and zeros together:

```
$#,##0;($#,##0);-
```

**Is it hardcoded?** Every typed-in value needs a cell comment recording where it came from, a requirement taken from the xlsx skill. The comment is added when the cell is created, not saved for the end, and follows this format:

```
Source: [System/Document], [Date], [Reference], [URL if applicable]
```

**Does the cell need its own border?** Not if it sits within a table, since individual cells stay borderless to keep tables clean and scannable. Borders remain mandatory for the model as a whole, in thick 1.5pt, medium 1pt and thin 0.5pt weights, because the skill holds that a model lacking professional borders is not client-ready.